**Questions about legacy artifacts in Claude**

*What makes an artifact "legacy"?*
The date and place it was made. A Claude artifact is something Claude builds for you to show other people, such as a document, single-page website, diagram, or small interactive tool. Any artifact made in a chat before September 16, 2026 is a legacy artifact.

*Do legacy artifacts still work?*
They do. You can keep using, publishing, and sharing the ones you have. You can't make new ones.

*How do I get the content out of one?*
The controls at the top of the artifact panel let you view the code, copy the content, or download it. Artifacts made from a template, such as docs, decks, and designs, use the "Export" button instead.

*Someone published a quiz game I like. Can I make my own version?*
You can on Free, Pro, Max, and Ultra plans, provided it is a legacy artifact published from a chat. Open the published artifact and click "Copy" to copy its code. Start a new chat, paste the code, and describe what should change, for example: "Here's the code for a quiz game. Change the questions to be about movies and add a timer." Then refine the result as you would any artifact of your own.

*Will my changes alter the original?*
No. Your version is separate, and nothing you do to it affects the published one.

*Is copying someone's artifact safe?*
Do it only with artifacts from people you trust. Pasting the code brings another person's code and content into your own chat, so give it the caution you would give a file from an unknown sender.